**`/context all` in Claude Code**

The `/context all` command in Claude Code can confirm that `CLAUDE.md`, the project instruction file, was loaded. Run it in a new session with Remote Control turned off:

```text
/context all
```

The output includes a list titled **Memory files**. An entry for `CLAUDE.md` in that list shows that Claude Code picked up the file for the session.